Tokens, cost and server tool requests for a Managed Agents thread on Amazon Bedrock (beta, Claude API) are reported together in the example response. Token counts are `input_tokens`, `output_tokens` and `cache_read_input_tokens`, plus `cache_creation` with `ephemeral_1h_input_tokens` and `ephemeral_5m_input_tokens`. Cost is `list_cost`, holding a string `amount` and a `currency` such as `"USD"`. Request counts are `web_fetch_requests` and `web_search_requests` under `server_tool_use`. An `active_seconds` field is included too. Get Session Thread (Amazon Bedrock) puts all of these in the `usage` object.